**A note to a new teammate on our Claude bash tool integration**

Welcome aboard. You'll be working on the service that gives Claude a shell through the Claude API's bash tool, so here is the mental model I wish I'd had.

The bash tool is a client tool. Claude decides which command to run and says so in a `tool_use` block. Everything beyond that choice is our job: the shell process, the timeout and the safety checks. A minimal implementation breaks into four steps:

1. Create a persistent bash session.
2. Process Claude's tool calls.
3. Return the result to Claude.
4. Implement safety measures.

We declare the tool like this in the Python SDK:

```python
tools=[{"type": "bash_20250124", "name": "bash"}]
```

`bash_20250124` is the current version, and you won't find an `anthropic-beta` header near it because it needs none. Claude Sonnet 3.7 (since retired) is the earliest model that accepts it, every later model does too, and that includes all current Claude models. We send requests to `claude-opus-5-6`.

Steps 2 and 3 form a loop. Once we send back a `tool_result` block holding the output, Claude either wants another command in the same session or finishes its answer. Watch `stop_reason`: while it reads `tool_use`, run the command and reply again.

Step 4 is where newcomers tend to overestimate the code. We filter commands with an allowlist, a list of what may run, because a blocklist lets through anything its author never thought of. That filter is a tripwire that catches obvious mistakes. What actually contains the commands is isolation, meaning the whole session runs inside a container or a virtual machine.